`agents.create()`, called as `client.beta.agents.create` in the Python and TypeScript SDKs, is where skills get attached in Claude Managed Agents (beta). Skills are reusable, filesystem-based resources that give an agent domain expertise, and the call accepts them in a `skills` array that becomes part of the agent definition. A single array can hold pre-built Anthropic skills and custom skills side by side, as this pair of entries does:

```json
"skills": [
  { "type": "anthropic", "skill_id": "pdf" },
  { "type": "custom", "skill_id": "skill_abc123" }
]
```